**Q: We'd be conveying GPL v3.0 code under a patent license we know we depend on, and the Corresponding Source isn't freely available. What must we do?**

Section 11 of the GNU General Public License v3.0, printed in THIRD_PARTY_NOTICES.md of anthropics/skills for FFmpeg 7.0.2, covers this. It applies when you convey a covered work knowingly relying on a patent license (an express commitment not to enforce a patent) while the Corresponding Source, the source offered with object code, is not available for anyone to copy, free of charge and under the License, through a publicly available network server or other readily accessible means. You must (1) make it so available, (2) give up the patent license's benefit for this work, or (3) extend the patent license to downstream recipients, consistently with the License.